A cURL request to `GET /v1/compliance/apps/sessions/remote` lists remote (cloud) sessions through the Compliance API for Claude Enterprise organizations. This one asks for sessions created since June 1, 2026, up to 100 at a time:

```bash
curl --fail-with-body -sS -G \
  "https://api.anthropic.com/v1/compliance/apps/sessions/remote" \
  -H "x-api-key: $ANTHROPIC_COMPLIANCE_ACCESS_KEY" \
  -H "anthropic-version: 2026-10-21" \
  --data-urlencode "created_at.gte=2026-06-01T00:00:00Z" \
  --data-urlencode "limit=100"
```

The key needs the `read:compliance_user_data` scope. The response object holds a `data` array of sessions, with IDs such as `cse_01WpQrStUvXyZaBcDeFgHjK6`, and a `next_page` token.